**Decision Guide: Ask Claude or Open MyCase?**

The 8am MyCase plugin links Claude to MyCase, the legal practice management software from 8am. Four questions sort out where a given job belongs.

**1. Does the job delete a record, record a payment or move a payment?**
Do it in MyCase. The plugin's listing states that records can't be deleted and payments can't be recorded or moved through Claude.

**2. Does the job review money or client activity?**
Ask Claude. Attorneys and staff can have Claude review time entries, invoices and trust balances. They can also have it read client portal messages and review leads. Reviewing an invoice or a trust balance is within the plugin's scope, while recording or moving a payment is outside it.

**3. Does the job add or change a record?**
Check the plan. Claude can add and update records on the Advanced MyCase plan. The listing's examples are creating tasks, events, notes, time entries and expenses, and sending a client a message through the MyCase client portal. Reading portal messages is therefore part of the general capabilities, and sending one is described for the Advanced plan. The same split holds for time entries, where reviewing is general and creating is described for Advanced.

**4. Does the job need the text inside a document?**
Check the plan again. Extracting text from documents and searching their content both depend on which MyCase plan the firm has.